`/litigation-legal:matter-workspace switch <slug>` changes the active matter in the litigation-legal plugin of Anthropic's claude-for-legal repository, in three steps. First it confirms that `matters/<slug>/matter.md` exists, and if it does not, it offers `/litigation-legal:matter-workspace new <slug>`. Next it edits the `Active matter:` line in the practice-level CLAUDE.md, the plugin's practice profile, to read `Active matter: <slug>`. Finally it shows the `matter.md` summary so the user can confirm they are on the right matter.